An incident runbook at a used-book pricing startup has one step under "leaked Claude key": delete the key. The developer reviewing it wonders whether that step always ends the exposure.

It may not, if **Allow API keys to perform sensitive actions** is on. That Claude Console setting lets API keys send sensitive Admin API requests, including those that change who has access, such as `POST /v1/organizations/invites`. A stranger who finds a Console Admin API key could use it to invite themselves as an admin. Deleting the key afterward wouldn't remove them from the organization, so the harm outlasts the key.

With the setting off, which is the default, no type of API key can perform sensitive actions. The startup can send those requests with a short-lived access token that has the `org:admin` scope, and switch the setting off on the Console's Security page once nothing needs it.